**Q: Someone on my team mentioned an Anthropic guide about rebuilding the software lifecycle around Claude. Who wrote it, and what does it cover?**

That is "The AI-native SDLC playbook," written by Louis Claxton and dated August 21, 2026. SDLC stands for software development lifecycle, the process that takes software from idea to production. The products listed on the guide are Claude Enterprise, Claude Code and Claude Tag. Its content is a set of best practices from Anthropic's Applied AI team, inspired by work with customers, for integrating Claude across each stage of that lifecycle to accelerate development and make processes run faster. The article lists a reading time of 40 minutes, and a PDF version with the same six stages, plays and worked examples can be downloaded.